A nonprofit program director named Tobias spends most afternoons assembling documents and spreadsheets, and the planning for next year's programs keeps slipping. He would like to hand the assembly work to someone else and keep the thinking for himself.

Claude Cowork is built for that kind of handoff. Anthropic's article of June 5, 2026 introduced it as "our new knowledge work agent." Anthropic says it lets users delegate the work of producing things like decks, docs, spreadsheets and emails to Claude, so they can focus on the more strategic and creative problems occupying their time. For Tobias, delegating means describing the goal, the outcome he wants and the cadence. Claude then lays out the steps and does the work, keeping him along at every step, while he turns his attention to program planning.